**What happens to a simulator after you detach, archive, or quit**

Ten minutes after you detach a simulated device from its pane, it shuts down, provided the desktop app booted it. Such a device also shuts down when every session that attached it has been archived, or when you quit the desktop app. None of these shutdowns happens while Apple's Simulator app or Device Hub (Xcode 27's place for managing simulator devices) is running; the devices stay on instead. This cleanup is part of the iOS Simulator pane in Claude Code Desktop, currently a public beta on macOS.